**I sent my message to a Claude Managed Agents session, and now I'm just sleeping ten seconds and hoping. How can my Python script tell when the agent has finished?**

One way is to poll the session's events until the last one has type `session.status_idle`. Add a deadline so that the loop can time out. The Claude Cookbook tutorial on prompt versioning and rollback (April 7, 2026) checks every second for up to 60 seconds:

```python
deadline = time.time() + 60
while time.time() < deadline:
    events = client.beta.sessions.events.list(session.id).data
    if events and events[-1].type == "session.status_idle":
        break
    time.sleep(1)
else:
    raise TimeoutError(f"session {session.id} did not idle within 60s")
```

The `if events` check guards against an empty list. The `else` branch runs only when the deadline passes without the session going idle.